Inference hooks are a Claude security feature that checks prompts before they reach Claude. Anthropic announced in the Claude changelog that inference hooks were out of beta for Claude Enterprise organizations. The entry was filed under the Security department and the Enterprise account type, and its headline read "Inference hooks, which check prompts before they reach Claude, are now out of beta."